**Reading the outcome of a Zoom local recording request**

After asking for permission to record locally with `RequestLocalRecordingPrivilege()`, a Windows app on the Zoom Meeting SDK can get one of four statuses. The Zoom plugin's local-recording guide, in Anthropic's knowledge-work-plugins repository, names them `LocalRecordingRequestStatus_Granted` for approval, `LocalRecordingRequestStatus_Denied` for refusal, `LocalRecordingRequestStatus_Timeout` when the request timed out, and `LocalRecordingRequestStatus_None` when there is no status. The result arrives through the callback below, and its type is the enum `RequestLocalRecordingStatus`.

```cpp
virtual void onLocalRecordingPrivilegeRequestStatus(
    ZOOMSDK::RequestLocalRecordingStatus status
) override;
```